**Q: I always figured that once our staff send something to Claude at work, Anthropic can do whatever it likes with it. Isn't that how it goes with our Claude for Work account?**

No. On a Claude for Work account (Team or Enterprise plan), Anthropic is the "Processor," the party that handles data on the customer's behalf. In that role it only processes the data submitted by Users as the customer instructs, and the purpose is to provide the Claude service. Your organization is the "Controller" under the Commercial Terms of Service and is the one that supplies those instructions. Anthropic also does not use data shared through its commercial products to train its models, unless you choose to participate in the Development Partner Program.